A platform lead, Hannah, discovers that three internal apps each carry their own copy of the same summarizing instructions for Claude. The copies have drifted apart, and a fix made in one never reached the other two.

Defining the instructions once as a prompt on a Model Context Protocol (MCP) server addresses this. An MCP prompt is a pre-built template that client applications use, and it brings four key benefits:

- **Consistency:** users get reliable results every time.
- **Expertise:** domain knowledge can be encoded in the prompt.
- **Reusability:** multiple client applications can share the same prompt.
- **Maintenance:** an update in one place improves all clients.

Hannah's team can merge the three copies into one server prompt, have each app use it and make future fixes there.